**I'm a developer, pretty new to this. I run `/login` in Claude Code and land on our identity provider's error page. We use Vertex AI with Workforce Identity. Anything I can do?**

Ask your admin whether the terminal's redirect URI is registered. With in-app Workforce Identity sign-in (**Vertex AI** with **Workforce Identity** on the Enterprise Admin Console's **Connection** page) and a sign-in flow that isn't `broker`, the URI ending in `/gateway-sign-in/callback` must be registered at the identity provider before developers use Claude Code 2.1.345 or later. Until then, `/login` ends on the provider's error page, so developers signed in to the organization can't send prompts. After a successful sign-in, the **Google Cloud sign-in** row of `/status` shows `signed in`.